Before letting Claude touch his email from a Slack channel, Marcus, a sales engineer, has three questions. Will it start without telling him? Will it see more than he can? Whose name goes on its actions?

Claude Tag's personal connectors, the tools Marcus added to his own claude.ai account, have a rule for each one:

- **Approval:** Claude asks him before it starts using his connectors in a channel.
- **Access:** Claude works with his permissions and reaches only what his account can reach.
- **Attribution:** Claude records what it does under his name.

In practice, Marcus posts a request that needs his email and answers a prompt in the thread that only he can see. If he later saves **Allow** or **Allow with review** for future requests, Claude starts tasks he @-mentions it for without showing that prompt.